**Known ID, hyphen, suffix: a naming pattern with consequences**

Take a known model's ID, append a hyphen, and add more text. A self-hosted Claude Managed Agents server handles a model added under such an ID differently from one added under an unrelated ID. The unrelated ID needs an explicit `fast_supported` value (whether `speed: "fast"` is accepted) and gets `64000` as its default `max_tokens`. The suffixed ID is exempt from that requirement and from that default. Both kinds of model are added through the file-only `models.settings` map.